**Claude Desktop migration stuck at `in_progress`. Why? And does deleting the status file hurt?**

During a move from a cloud provider to Claude Enterprise, an entry in `history-import-status.json` (written by Claude Desktop 4.16336.0 and later) can stay `in_progress` in these situations:

- The user hasn't opened Claude again yet.
- Tasks run only in the VM sandbox in Claude Enterprise, so the migration waits.
- Your organization's skills settings are still off.
- Anthropic has paused a migration step.

The entry's `pending` field names the steps that haven't run yet. As for deleting the file, Claude writes it again the next time it opens signed in to your organization.